**I heard that user profiles are a `bedrock-mantle` feature. Must we migrate off `bedrock-runtime` to attribute Claude requests to our customers?**

No migration is needed for this. User profiles work on both Amazon Bedrock offerings: Claude in Amazon Bedrock (`bedrock-mantle`) and Claude on Amazon Bedrock (`bedrock-runtime`).

On `bedrock-runtime`, three interfaces can carry a user profile ID: the Messages API, `InvokeModel` and `Converse`. Streaming is included. The exceptions on Bedrock are requests to Claude Opus 4.1, which can fail with a `400` if the ID is present, and batch inference jobs. Leave the ID out of both, and those requests won't be attributed to an end customer.